Ticket volume jumped on Tuesday, and a support manager at a logistics software firm cannot tell whether the complaints share a cause. Reading each conversation would take her team the rest of the week.

The analytics in Chatbase, a customer support platform that uses Claude, are meant for this job. Managers can quickly spot trends, such as multiple customers facing issues with a specific integration, and then drill down into the relevant tickets to understand root causes. Anthropic's case study describes this as a shift from manual review to AI-powered analysis that lets teams focus on strategic problems. It adds that the same analytics serve people outside support: product teams use them to identify improvement opportunities, and executives use them to make data-driven decisions about customer experience improvements.